Keeping a deployed app running involves checking status, reading logs, errors and build logs, setting environment variables, rebuilding, and running one-off commands like migrations. A Claude marketplace listing says Claude performs each of these after deployment, and that secret values remain masked when environment variables are set. The plugin that gives Claude these abilities, by its listing's account, is Nimbus Land.